An administrator who wants to cap both the spending and the rate of API usage of a Claude Platform workspace should plan on visiting two places in the Claude Console. No single page holds both settings. A workspace's rate limits are set on one Console page, and its spend limits are set on another.